To tell whether an item in Anthropic's Compliance API is a page or site from a Claude product or a document built from a built-in type, read the `artifact_type` field on its `ArtifactListResponse` object. Claude Code, chat and Cowork are examples of products that the pages and sites come from. Claude Docs, Slides and Design are examples of Anthropic's built-in types. The Compliance API calls an item of either kind an Artifact.